# How to Take an Agent from Prototype to Operation on the Claude Platform

Anthropic describes a "command center" for the Claude Platform, with built-in analytics and controls in four areas. The steps below follow those areas and note related platform options along the way.

1. **Build.** Prototype prompts, upload skills and files, and configure the agent. When planning the design, consider the advisor strategy, a beta feature in which faster, affordable models call more intelligent models to evaluate plans or work so that performance improves.
2. **Deploy.** Run the agent on a hosted environment with vaults and memory.
3. **Monitor.** Track usage, cost, caching, and rate limits, broken down by model and by API key. The caching data is relevant to agents that use prompt caching, the feature for supplying Claude with background knowledge and examples. Anthropic puts its benefit for long prompts at approximately 60% lower latency and up to approximately 97% lower cost.
4. **Manage.** Control API keys, members, token limits, and security for each workspace.

Two further Claude Platform options may enter the plan.

**Residency** applies to customers working on their cloud provider. It lets them select where data is stored and where requests are processed, from regions in the United States, Europe, Canada, and Asia-Pacific.

**Claude Marketplace** applies when a team wants a Claude-powered solution from one of Anthropic's partners. A customer with an existing Anthropic commitment can use that commitment to pay for the solution.